# Code Reference: What `ChatArea.tsx` Controls in the Claude Customer Support Agent

In the Claude Customer Support Agent quickstart (repository anthropics/claude-quickstarts), the file `ChatArea.tsx` holds settings behind two of the app's key features: Claude-powered chat and contextual knowledge retrieval through Amazon Bedrock. The app's other features are real-time thinking and debug display, knowledge base source visualization, user mood detection with appropriate agent redirection, and a highly customizable shadcn/ui interface.

## `knowledgeBases`

This array of type `KnowledgeBase[]` lists the Amazon Bedrock knowledge bases that the app consults for context while a conversation runs. Each entry pairs an ID with a name, and more than one entry is allowed.

```typescript
const knowledgeBases: KnowledgeBase[] = [
  { id: "your-knowledge-base-id", name: "Your KB Name" },
  // Add more knowledge bases as needed
];
```

## `models`

Typed as `Model[]`, this array defines which Claude models are available. The README shows Claude Haiku 4.5 and Claude Sonnet 4.6, with room for further entries.

```typescript
const models: Model[] = [
  { id: "claude-haiku-4-5-20251001", name: "Claude Haiku 4.5" },
  { id: "claude-sonnet-4-6", name: "Claude Sonnet 4.6" },
  // Add more models as needed
];
```

## `selectedModel`

Which model is currently in use depends on the `selectedModel` state variable. Its initial value is the Claude Haiku 4.5 ID, so that model is the default.

```typescript
const [selectedModel, setSelectedModel] = useState("claude-haiku-4-5-20251001");
```

Switching happens in the interface through a dropdown component, which updates `selectedModel`.